**Q: Is fetching a self-hosted work item generally available now? I was going to drop the beta header from my requests.**

It is a beta endpoint. The Claude API's Get Work Item call, `GET /v1/environments/{environment_id}/work/{work_id}`, retrieves one unit of work in a self-hosted environment, and its example requests send these two headers:

```bash
-H 'anthropic-version: 2026-10-21' \
-H 'anthropic-beta: managed-agents-2026-04-01'
```

The same pair appears in the examples for the Claude API, for Claude Platform on AWS, and for Claude Models on Google Cloud (Anthropic managed). Both headers are listed as optional for this endpoint, but sending `managed-agents-2026-04-01` as the beta value and `2026-10-21` as the version keeps your request matched to those examples.